How much time went to a particular client, how much one colleague spent, and how time adds up for the team as a whole are questions an accounting practice can ask Claude. The answers draw on practice data from Dext, a bookkeeping automation platform. In the Dext connector's marketplace listing, these time reports fall under the heading Capacity.